**Tool forms in the MCP Inspector TUI**

In the MCP Inspector's terminal interface, pressing **Enter** on a tool opens a form built from the tool's input schema. An argument declared with `type: "array"` and `items.enum` becomes a multi-select: **Enter** opens it, **Up** and **Down** move, **Space** toggles a value, and **Enter** saves. The argument's `minItems` and `maxItems` are displayed while you edit and are checked before the call is sent.